**`max` effort and lengthy rewrites on Claude Fable 5.1**

`max` is the effort level at which Claude Fable 5.1 is most prone to extended thinking before its reply begins, and `xhigh` shows the same pattern. On a request for one long deliverable, such as rewriting a long document from start to finish, the model might compose much of the text while thinking and then produce it a second time in the reply. The cost is a longer wait and more output tokens. Running these requests at `high`, the recommended starting effort, is the simplest fix. Reserve `xhigh` and `max` for cases with a measured quality gain.